`/oc-status` does not retry failures. The skill, from the litigation-legal plugin in Anthropic's claude-for-legal repository, drafts status emails to outside counsel in markdown and, when the Gmail MCP server is authenticated, as Gmail drafts too. If Gmail draft creation fails partway through a run, the skill logs the failure and carries on with markdown drafts. The user can try again after fixing authentication.